`description` is the free-text attribute that says what a memory store contains, as documented for the `anthropic_beta_memory_store` data source in the Anthropic Terraform provider. It holds up to 1,024 characters and is an empty string when unset. When the store is attached to a session, the description is included in the agent's system prompt, so the documentation advises wording it to be useful to the agent.